An online tailor's TypeScript backend has two loose bags of data: body measurements, and whatever style requests a customer dreams up. Both are typed as `z.record()`, and `claude-sonnet-5-6` returns both empty.

Structured outputs on the Claude API let Claude return only keys that the schema lists, so each bag needs a replacement, chosen by whether its keys are known. The measurements are always chest, waist and inseam, which suits `z.object()` (in Python, a nested Pydantic model would replace a `dict`). The style requests can't be predicted, which suits an array of items with a `key` and a `value`:

```typescript
const Order = z.object({
  measurements: z.object({
    chest: z.number(),
    waist: z.number(),
    inseam: z.number(),
  }),
  requests: z.array(z.object({ key: z.string(), value: z.string() })),
});
```

A request such as a contrast lining then arrives as one pair in `requests`.